A student teacher looks over a tiered worksheet and notices that the first problem has a full hint, the second a smaller one, and the later problems none at all. He wonders whether some hints were left out by mistake.

In the `k12-lesson-differentiation` skill, part of the anthropics/k12-teacher-skills repository, that arrangement is intended. It is the fade pattern of the skill's rule R7, and it is expressed through scaffold blocks, the support blocks placed directly before a task in `differentiation.json`. Task 1 gets a scaffold block, Task 2's scaffold is lighter, and later tasks have none. The task wording is untouched throughout, since each task is pulled from the file's `shared` content by its key. The fading comes from which tasks have a scaffold in front of them and how heavy that scaffold is.